**Q: Any community side to Claude Startups, or just credits?**

There is a community side, with two parts. Members of Claude Startups, Anthropic's program for founders building companies on Claude, get access to events such as Founder House, hackathons, and meetups. Anthropic notes that space at these events is limited. Members also get access to Anthropic's Startup Newsletter, which carries product and ecosystem news and gives companies a chance to be featured. Both benefits appeared in Anthropic's October 6, 2026 announcement expanding the program, alongside virtual office hours with the Applied AI team and help with Claude Marketplace listings.